**How to validate a change to claude-for-legal before opening a PR**

Contributors to anthropics/claude-for-legal, a Claude Code plugin marketplace of legal plugins, are asked by its CLAUDE.md to run checks locally before opening a pull request. The repository follows the same conventions that `anthropics/claude-plugins-official` enforces in CI, and these commands are the local equivalent.

**Step 1: validate schemas.** This check is the source of truth. It runs `claude plugin validate` on the marketplace manifest, on every top-level directory that has a plugin manifest, and on the vendor plugin.

```bash
claude plugin validate .claude-plugin/marketplace.json
for d in */; do [ -f "$d/.claude-plugin/plugin.json" ] && claude plugin validate "$d"; done
claude plugin validate external_plugins/cocounsel-legal
```

**Step 2: lint cookbook tool scope.** The lint covers the managed-agent cookbooks, whose orchestrators must not over-grant tools.

```bash
python3 scripts/lint-tool-scope.py
```

**Step 3: load every JSON file.** A Python one-liner passes each `**/*.json` file to `json.load` as a sanity check.

```bash
python3 -c "import json,glob; [json.load(open(f)) for f in glob.glob('**/*.json', recursive=True)]"
```

If the change touched an agent, a skill or a command, confirm its frontmatter, the metadata block of the Markdown file. An agent file in `agents/*.md` needs both `name` and `description`. A skill file at `skills/<name>/SKILL.md` needs `description`, and so does a command file in `commands/*.md`. A description that runs over several lines can be written as a `>` block scalar, which `claude plugin validate` parses correctly.